Deferred tools, those marked `defer_loading: true`, get special treatment from the Claude API's preserved-thinking prefix check, which verifies that the conversation ahead of a replayed thinking block is unchanged. A new deferred tool may be added to a request without invalidating earlier thinking blocks, but only if nothing has referenced that tool yet.

```json
{
  "name": "search_invoices",
  "description": "Search invoices by customer",
  "input_schema": {"type": "object"},
  "defer_loading": true
}
```

An entry like this one, new at a later turn and unreferenced so far, is not an edit to report.